**Stale but valid, or sent by value**

A deploy that edits a tool's description while conversations are open leaves two sound paths on Claude models with preserved thinking, such as Claude Mythos 5.2, whose thinking blocks must be replayed against the tool set that produced them. Which path applies depends on one beta. If the app cannot use it, each open conversation keeps replaying the tool text it started with, outdated yet accepted by the check. If the app can use it, the new definition goes out by value under the same name. The beta is `inline-tools-2026-09-15`.